**I'm building monitoring for our self-hosted Managed Agents workers. What can I watch on the client side to spot a worker that failed its job?**

Watch for an idle that asks for action when there's nothing to act on. Each time a Claude Managed Agents session on a self-hosted sandbox emits `session.status_idle` with `stop_reason.type` `requires_action`, look for an unanswered call:

- an `agent.tool_use` or `agent.mcp_tool_use` evaluated as `ask`, meaning it needs your confirmation
- an `agent.custom_tool_use` that needs your result

If at least one is pending, the pause is ordinary and you answer it. If none is, the worker failed the work item it claimed, and that's your alert. The typical cause is a memory-store mount error, which is logged only on the worker host, so point the alert at that machine's logs.